Text that the Security posture page in claude.ai does not display can be lost through two actions. Clearing the attestation removes it, and a new attestation on the same control can remove it if the page lets the save through. The risk concerns attestations made before comment-blocking data-handling settings applied, such as those of a HIPAA-ready Enterprise plan. When the text might be needed, the first step is contacting the organization's Anthropic account team about this possible hidden comment.